**Our tutoring bot on `claude-sonnet-5-6` notices around turn twelve that the student needs simpler language. A colleague says my only choices are losing the cache or disguising the rule as a user message. True?**

No, there is a third option: a mid-conversation system message. Leave the top-level `system` field as it is and append a message with `role` `"system"` where the rule becomes relevant:

```json
{
  "role": "system",
  "content": [
    {"type": "text", "text": "Use short sentences and define every new term."}
  ]
}
```

Everything before this message is unchanged, so the next Messages API request still reads that prefix from the prompt cache. On `claude-sonnet-5-6` and the other supported models, the appended text is applied as a system instruction rather than as ordinary user text. Rewriting the top-level field would invalidate the cache for everything after it.